**My long Claude agent run gives up after a few scattered network blips, even with many good turns in between. How should the retry counter work?**

Count consecutive failures rather than total ones. For the TypeScript SDK's streaming beta tool runner, reset the counter whenever a turn completes, which is right after `finalMessage()` resolves:

```typescript
class TruncatedToolInput extends Error {}

for (let attempt = 0; ; attempt++) {
  try {
    for await (const messageStream of runner) {
      for await (const event of messageStream) { /* handle events */ }
      const message = await messageStream.finalMessage();
      attempt = 0;
      // check message.stop_reason here
    }
    break;
  } catch (err) {
    if (err instanceof Anthropic.APIError || err instanceof TruncatedToolInput || attempt >= 2) {
      throw err;
    }
    runner = client.beta.messages.toolRunner({ ...runner.params });
  }
}
```

The catch block rethrows in three cases: an `Anthropic.APIError`, your own `TruncatedToolInput` (thrown deliberately for a cut-off tool input), or `attempt >= 2`. Other errors lead to a new runner.